**Q: I assumed that giving Claude the bash tool means Anthropic runs the shell commands in its cloud. Is that right?**

No. On the Claude API, the Anthropic-provided bash tool is client-side. Claude emits the shell commands, and your harness (the application code that handles Claude's tool calls) is what executes them. Anthropic defines the tool and provides a reference implementation, so you have a starting point for the execution side.

Choose the bash tool when Claude needs to run shell commands and you are prepared to run them yourself. If what you had in mind was a sandbox managed by Anthropic, that is a different tool: code execution, which is a server-side, Anthropic-hosted container with its own built-in bash sub-tool.